Some coding tasks can be spelled out completely before any work begins, so nothing is left to decide while Claude is working. If you can state the requirements precisely and foresee no need to redirect Claude mid-task, you have no reason to sit and watch. Hand that kind of job to a cloud session in Claude Code, which runs remotely against your GitHub repository rather than locally in Claude Desktop, a terminal, or an IDE, and return to it when it has finished.